A senior developer spent a week cleaning up a tangled billing module with AI help, and the module is now shorter and better. She worries that a dashboard tallying how much code she wrote will make the week look unproductive.

The number on such a dashboard comes from the Claude Code telemetry metric `claude_code.lines_of_code.count`, which measures code additions and modifications. The Claude Code ROI guide in the `anthropics/claude-code-monitoring-guide` repository supports her concern. It rates this metric low reliability, the lowest rating among its three core productivity metrics, because lines of code can be misleading. Its example is her case: refactoring may reduce lines of code while improving quality.

She can point her manager to `claude_code.pull_request.count`, the count of pull requests created during Claude sessions, which the guide rates high reliability.